A team making a slide-deck generator tested it on a Docker Compose stack, where attached briefs reached the agent's sandbox and finished decks came back. After they moved to Kubernetes and configured a bucket, attached files no longer showed up in the sandbox.

For self-hosted Claude Managed Agents, copying files in and out of sandboxes depends on how the sandboxes are run, even with the Files API (in preview) enabled:

- **Docker Compose:** copying starts when you turn on the Files API.
- **Kubernetes:** you also turn on copying, as its own step.
- **Workers that you start yourself:** these need another way to move data in and out.

The team had finished only half of the Kubernetes setup. Turning on copying involves building the `cma-filesync` image, setting `sandbox.files.enabled` to `true` in each environment's sandbox values file, and upgrading the sandbox chart. Before that, every sandbox image must be built with the scripts and `ant` version in the release's archive, or new sandbox pods can't run any session. Only new sessions get copying.